The launch checklist for a car rental chatbot has one unassigned item: "build something that purges Anthropic's encrypted files from our bucket." Nobody on the team needs to take it.

This chatbot runs on Claude Platform with Enterprise Frontier Safeguards (EFS, in beta), and its customer-owned storage is an Amazon S3 bucket. The encrypted files are Sealed Safety Data, which consists of prompts, responses, and model reasoning in Anthropic's encrypted format. For that combination of platform and bucket, the customer sets up no cleanup. Anthropic deletes each object from the bucket once everything in it is past the retention period, which is up to 28 days after the request is sent. One exception belongs in the team's notes when the item is crossed out: old versions and some objects stay longer than the retention period.